Not every gap between a regulation and a company policy gets fixed, and choosing to leave one is legitimate, though the choice should be written down. The suggested record names a condition the company doesn't meet, which explains why the requirement doesn't apply, and a trigger that would prompt revisiting it: `"Requirement applies only to [condition we don't meet]. Revisit if [trigger]."` This template comes from the risk-acceptance mode of gap-surfacer, a skill in Anthropic's regulatory-legal plugin in the claude-for-legal GitHub repository.